**I've been going through the README for Anthropic's devcontainer-features repo from memory. The publish command it gives starts with `devcontainer features publish`, plural, the same as the test command, doesn't it?**

Not as the README writes it. For publishing the Claude Code feature with the dev container CLI (github.com/devcontainers/cli), the README of anthropics/devcontainer-features gives this command, with the singular `feature`:

```bash
# Publish the feature
devcontainer feature publish -n anthropics/devcontainer-features .
```

The plural form appears in the README's test command, `devcontainer features test -f claude-code .`, which may be what you are remembering. In the publish command, `-n` is followed by `anthropics/devcontainer-features`, and the line ends with a `.`.